**Q: I teach at a community college and want my students to actually learn to work with AI, not just get graded on it. Does Anthropic have anything on building assignments for that?**

Yes. Claude Academy has a course for educators called Teaching AI Fluency, and one of its lessons is "Designing assignments for AI Fluency." The lesson is about assignments that serve two purposes at once: students develop AI Fluency by doing them, and they demonstrate that fluency so you can assess it. Its video covers design principles, types of assignments, and ways to cope with the extra material that AI-enhanced work produces. An exercise then has you design an assignment of your own in conversation with an AI.